Each task that an open-source maintainer hands to Claude ends with the same addition: "target the release branch, please." When she forgets to type it, the pull request lands in the wrong place.

Project instructions in Claude Code Projects solve this. Projects are in public beta on Pro, Max, Ultra, Team, and Enterprise plans. The instructions are text sent to each new thread, the session Claude starts for a task, and to Claude in the project conversation. They are the brief every new thread starts from, so a rule stated once reaches all new threads, including ones that run on her own computer through Remote Control.

She clicks the gear in the project header to open **Project settings**, goes to **General > Project instructions**, and adds the branch rule. She can also ask Claude to change the instructions for her.